**Support reply: "Can one config flag turn thinking off everywhere?"**

*You wrote:* Our service calls several Claude models on more than one cloud. We want a single switch for thinking.

Thanks for the details. A single switch runs into two limits, one from the model and one from the product.

The platform isn't the obstacle for Messages API traffic. Thinking, the reasoning that Claude does ahead of its answer, is available there for all models on the Claude API, Amazon Bedrock, Amazon Bedrock (bedrock-runtime), Claude Platform on AWS, Microsoft Foundry, Claude Models on Google Cloud (Anthropic managed) and Claude Models on Google Cloud (Google managed).

The model matters more. All Claude models support thinking, but defaults and accepted values vary by model. In a Messages API request, this setting turns thinking off:

```json
"thinking": {"type": "disabled"}
```

It does so only on models that accept `"disabled"`, and just a few let you turn thinking off. The opposite case exists too: where thinking is off by default, you set `thinking` to enable it. Keep a per-model table in your configuration in place of one global flag, and check each model's accepted values before adding it.

The product sets the second limit. The Messages API starts with thinking on and lets you adjust it through the field above. Managed Agents keeps thinking on at all times and handles the configuration itself, so your flag can't apply to those agents.

If cost or latency prompted the request, try lower effort first. Note also that changing the thinking type between requests makes cached messages miss.